Fatima looks after app registrations for a retail chain. The developer tools team, which manages Claude Code from the Enterprise Admin Console, asks her to prepare Microsoft Entra so that terminal users can sign in through a browser. Their connection uses the `broker` flow, the operating system's sign-in component, which Claude Code can't use.

Her part is a redirect URI. She opens the Entra app registration whose client ID appears on the organization's **Connection** page and, under **Mobile and desktop applications**, adds:

```
http://127.0.0.1/gateway-sign-in/callback
```

If the connection's **Redirect host** is `localhost`, she adds the `localhost` form of the address. Should the portal refuse it, she adds the address in the app manifest as a redirect URI for a public client (mobile and desktop). With the URI in place, the team can go on toward turning on **Allow Claude Code to sign in with the browser instead of the Entra broker**.